Some product photos for Wen's online shop sit in a folder, while others live on a supplier's website. Planning a LlamaIndex script to caption them with Claude, Wen assumed two separate model calls with different arguments would be needed.

Only the loading differs. In the Claude Cookbook "Multi-modal" notebook (March 8, 2024, Python), `SimpleDirectoryReader` loads local files and `load_image_urls` loads web images, and both results reach `AnthropicMultiModal.complete` through the same `image_documents` parameter:

```python
from llama_index.core import SimpleDirectoryReader
from llama_index.core.multi_modal_llms.generic_utils import load_image_urls
from llama_index.multi_modal_llms.anthropic import AnthropicMultiModal

anthropic_mm_llm = AnthropicMultiModal(max_tokens=300)
image_documents = SimpleDirectoryReader(input_files=["prometheus_paper_card.png"]).load_data()
image_url_documents = load_image_urls(image_urls)  # image_urls: a list of URLs

response = anthropic_mm_llm.complete(
    prompt="Describe the images as an alternative text",
    image_documents=image_url_documents,  # or image_documents
)
```

`AnthropicMultiModal` is LlamaIndex's class for image understanding with Anthropic models. Wen can write one captioning function and feed it from either loader.